**`file_upload.id` in a Files API PDF request (Python SDK)**

`file_upload.id` links an upload to a message. In the Anthropic Python SDK, `client.files.upload` returns the object, and its `id` fills `file_id` in a `document` block, followed by a text block holding the question.

```python
client = anthropic.Anthropic()

with open("/path/to/document.pdf", "rb") as f:
    file_upload = client.files.upload(file=("document.pdf", f, "application/pdf"))

message = client.messages.create(
    model="claude-opus-5-6",
    max_tokens=1024,
    messages=[{
        "role": "user",
        "content": [
            {"type": "document", "source": {"type": "file", "file_id": file_upload.id}},
            {"type": "text", "text": "Summarize the conclusions."},
        ],
    }],
)
```

Base64-only platforms (Amazon Bedrock, bedrock-runtime, Google-managed Google Cloud) do not accept this source; Microsoft Foundry needs a Hosted on Anthropic deployment.